**Decision guide: choosing a module in "Claude with Google Cloud's Vertex AI"**

A developer working with Claude on Google Cloud's Vertex AI may have one specific question. This guide matches four common needs to modules of the Claude Academy course "Claude with Google Cloud's Vertex AI".

**You want to measure how well a prompt performs.** Go to Prompt evaluation. It walks through a typical eval (evaluation) workflow, generating test datasets and running the eval. Grading is taught in two lessons, one on model based grading and one on code based grading.

**You want to write the prompt better.** Choose Prompt engineering techniques. Its four technique lessons are being clear and direct, being specific, structuring prompts with XML tags and providing examples.

**You want Claude to work with tools.** Tool use with Claude is the module to open. It teaches tool functions and tool schemas, how to handle message blocks and how to send tool results. Later lessons cover multi-turn conversations with tools, using multiple tools, the batch tool, tools for structured data, the text edit tool and the web search tool.

**You are building retrieval.** The Retrieval Augmented Generation (RAG) module begins with text chunking strategies and text embeddings, then presents the full RAG flow and how to implement it. It continues with BM25 lexical search, a multi-index RAG pipeline, reranking results and contextual retrieval.

When both prompt modules look relevant, note the course order: Prompt evaluation comes before Prompt engineering techniques.